**How does Claude know which of my results answers which call when a Go response asked for several tools?**

By the ID you pass when building each result. In the Claude Go SDK, `anthropic.NewToolResultBlock(toolUseID, content, isError)` takes the call's `tool_use_id` first, and that value is `block.ID` on the tool call block. The content comes second, and `false` goes last when the call succeeded. Gather the blocks in a slice, then return them together as one user turn:

```go
toolResults := []anthropic.ContentBlockParamUnion{}
// for each tool call:
toolResults = append(toolResults,
    anthropic.NewToolResultBlock(block.ID, result, false))
// after all calls:
messages = append(messages, anthropic.NewUserMessage(toolResults...))
```

`NewUserMessage` is variadic, so `toolResults...` spreads every result into that single message.